PR Steward, Claude's feature that pushes fixes to pull requests, can have a fix on a bot's pull request merge before any person reads it. Examples include setting `allow_auto_merge: true` under `steward:` in `.claude/skills/steward/SKILL.md`, a person starting PR Steward on a pull request that has GitHub's auto-merge on, auto-merge being turned on after PR Steward starts, and a bot that merges its own pull requests. The repository's branch rules decide whether the fix needs a review first.